The volunteer who maintains a museum's audio-guide scripts is planning her summer. Her generator calls `claude-opus-4-1-20250805`, and in June 2026 she wonders whether the upgrade can wait until the autumn exhibition.

It cannot. On June 5, 2026, Anthropic announced the deprecation of Claude Opus 4.1, the model behind that ID, and scheduled its retirement on the Claude API for August 5, 2026. That left two months between the announcement and the retirement date. The recommended migration target was Claude Opus 4.8, whose model ID is `claude-opus-4-8`.

The practical step is to replace the model ID in the generator, produce a few sample scripts with Claude Opus 4.8, and finish the switch before August 5, 2026:

```
old: claude-opus-4-1-20250805
new: claude-opus-4-8
```